A protocol writer at a small device company is planning a draft and wants to know how much room goes to leftover blood samples, to who does which job, and to how participant safety is watched. She is using the clinical-trial-protocol skill, a Claude Code skill in Anthropic's anthropics/healthcare GitHub repository. Its Step 4 reference file, `04-protocol-operations.md`, tells Claude to draft three subsections on these topics at set lengths. Section 10.4, "Future Use of Stored Specimens and Data", gets 30 lines. Section 10.5, "Key Roles and Study Governance", gets 40 lines. Section 10.6, "Safety Oversight", gets 50 lines.

She should treat the result as a starting draft. The skill's README warns that its protocols are preliminary only and do not constitute an official determination or approval by the FDA or an institutional review board (IRB), and that professional consultation is required.